**Design note: administrator controls that arrived in Claude Code, June 23–25, 2026**

This note collects four controls for a team that manages Claude Code centrally and is moving from a version older than 2.1.187.

*Model choice.* Version 2.1.187 (June 23, 2026) added org-configured model restrictions. They cover four entry points: the model picker, the `--model` flag, the `/model` command and the `ANTHROPIC_MODEL` environment variable. A user who selects a restricted model sees a "restricted by your organization's settings" message.

*Secrets inside the sandbox.* The same release introduced the `sandbox.credentials` setting. Its job is to stop sandboxed commands from reading credential files and secret environment variables.

*Shell review in auto mode.* Without further configuration, the auto-mode classifier receives only commands that match arbitrary-code-execution patterns. Version 2.1.193 (June 25, 2026) added `autoMode.classifyAllShell`, which sends all Bash and PowerShell commands through the classifier. That release also began displaying the reason for an auto-mode denial in three places: the transcript, the denial toast and the recent denials list in `/permissions`.

*Telemetry.* This item can change a deployment's output with no configuration edit. Version 2.1.193 added the OpenTelemetry log event `claude_code.assistant_response`, which holds the model's response text.

| `OTEL_LOG_ASSISTANT_RESPONSES` | Result |
|---|---|
| `1` | Response text is logged unredacted |
| `0` | Logging stays prompts-only |
| unset | Follows `OTEL_LOG_USER_PROMPTS` |

Because of the third row, a deployment that already logged prompt content started receiving response content on upgrade. A team that wants its logs to stay as they were sets the variable explicitly:

```bash
export OTEL_LOG_ASSISTANT_RESPONSES=0
```